An integration test at a podcast hosting company keeps failing. It sends an alphabetized add-on list with two new items near the top, reads the list back, and finds a different order.

The test's expectation is wrong. In the Claude Tag API (beta, for Claude Enterprise organizations only), Update Bundle Plugins can't reorder the plugins of a Bundle, which is the set of instructions and access attached to Slack channels or workspaces. Plugins you keep stay in their existing order. Added plugins come after them, in the order you sent.

Suppose the Bundle holds plugins C and A, in that order, and `plugin_ids` is sent as A, B, C, D. The result is C, A, B, D. The test should either compare the lists without regard to order or expect kept plugins first, followed by the new ones as sent.